**A planning conversation about speeding up a Claude API agent**

**Noor:** I have four changes lined up for the agent loop. I'd like to merge them, time one request, and call it done.

**Tomas:** One of them returns more data per tool call and another lowers effort across the task. Those alter what the model reads and writes from start to finish, so they need the whole eval, our quality-scored task set. A single request can't show their effect.

**Noor:** Then everything goes through the full eval for timing?

**Tomas:** Only what needs it. There are four routes: the whole eval, one request shape, the logs, or a count on recorded runs. For each change we take the least expensive route that's able to see it, and that depends on what the change touches. Whatever the route, nothing is a win until the eval shows quality held.

**Noor:** Why not test all four as a bundle?

**Tomas:** Effects don't add up neatly. We compare each change on its own with the current setup, keep the ones that helped, and then measure those in combination. If many levers competed, a search over configurations would be worth considering.

**Noor:** My fourth idea is hedged requests for the slow tail. A hedge adds a second attempt's cost for every task that reaches the deadline.

**Tomas:** That makes it a paid lever, so we show two results next to each other. One is our best configuration at today's cost or less, which is what we gain with no money added. The other is our best within the cost limit. The gap between them shows what the extra spend buys.